Identical code behaves differently in two Vertex projects at a translation agency. The tool corrects glossary terms inside earlier messages, then resends the conversation to Claude Fable 5.1. The project in use since spring accepts this, while one that first called Claude in September 2026 returns a 400.

Under "preserved thinking", editing earlier turns invalidates Claude Fable 5.1's thinking blocks, the reasoning saved from previous turns. On Bedrock and Vertex, the 400 for edited history applies to accounts and projects that first used Claude there on or after August 31, 2026. Earlier ones might or might not get it, so the older project's tolerance is not guaranteed.

The tool should leave past messages intact and send corrections as new ones. A beta of opt-in controls for this behavior is on the Claude API, Claude Platform on AWS, Bedrock and Vertex. It is unconfirmed on Foundry.